**Three mistaken assumptions about `ant apply` and Claude Managed Agents**

`ant apply` (`ant` CLI 1.30.0 or later) reads resource definitions from files in a repository, shows a plan, and creates or updates the matching Claude API resources. Newcomers tend to misread its role in three ways.

**"The status says `created`, so my agent is already working."** That status means the agent resource now exists and its ID has been written to `claude-lock.json`, the lockfile that maps files to resources. Running the agent is the following step, and a developer takes it by starting a Managed Agents session.

**"Only agents can be written as files, so schedules must be set up some other way."** Scheduled deployments, a part of Claude Managed Agents that is configured through deployment fields, can be declared as files too. They stand alongside agents, environments, skills, memory stores and vaults. A project that holds both an agent file and a deployment file is applied by naming its directory:

```bash
ant apply --yes .
```

The trailing `.` matters. A bare `ant apply --yes` reconciles only the files that the lockfile already tracks, so a deployment file added in the latest commit would be skipped.

**"To halt a deployment temporarily, I delete its file and prune."** The `--prune` flag removes any resource that is still in the lockfile but has no file declaring it, which is a larger action than a temporary stop calls for. Scheduled deployments support pausing, and that is the feature that fits a short break such as a holiday week. Pruning fits the case where the team has finished with the deployment altogether.